**Q: We're building live captions plus a mood indicator for Zoom calls. How fast should each be, according to the Zoom plugin?**

The AI Integration guide in the Zoom plugin, part of the partner-built folder of Anthropic's knowledge-work-plugins repository, gives them different targets. Live captions should come in under 500ms, and the guide recommends streaming speech-to-text for them, naming Deepgram and AssemblyAI as examples.

Sentiment, which produces the mood indicators, has a looser target of under 2 seconds. For it, the guide recommends batching every 10-15 seconds. Captions therefore have the tighter budget and a streaming approach, while sentiment is handled in periodic batches.